`events.send()` carries the output of a host-executed custom tool back into a Claude Managed Agents session. The payload is a `user.custom_tool_result` event whose `custom_tool_use_id` is `event.id`, the ID of the `agent.custom_tool_use` event that requested the call. In the TypeScript SDK, with `result` holding the tool's output:

```ts
await client.beta.sessions.events.send(session.id, {
  events: [{
    type: 'user.custom_tool_result',
    custom_tool_use_id: event.id,
    content: [{ type: 'text', text: JSON.stringify(result) }],
  }],
})
```